**Haiku's the cheap model, so I figured cache-warming pings would be practically free on Claude Haiku 5.5. Why isn't it recommended there?**

What matters is the cache read price relative to the input price, since a keep-alive request costs roughly one cache read. Claude Haiku 5.5 reads the prompt cache at the standard 0.1x of its input price, double the 0.05x of Claude Opus 5.5 and Claude Sonnet 5.5. By list prices, each ping costs twice as much in relative terms.

For Haiku 5.5, follow the any-model rules. Use the 5-minute default when turns are seconds apart or gaps over an hour are common, and the 1-hour duration when about 1 gap in 20 or more falls between 5 minutes and an hour and few run longer.